**Q: How do I tell a background shell command from a subagent when a task starts? Using the Python Agent SDK.**

Check `task_type` on `TaskStartedMessage`, the message that the Python Agent SDK (`claude-agent-sdk`) emits when a background task starts.

```python
@dataclass
class TaskStartedMessage(SystemMessage):
    task_id: str
    description: str
    uuid: str
    session_id: str
    tool_use_id: str | None = None
    task_type: str | None = None
```

`task_type` takes values such as `"local_bash"` for background Bash commands and Monitor watches, `"local_agent"` for subagents, `"mcp_task"` for background MCP tool calls, or `"remote_agent"`. Because Monitor watches share `"local_bash"`, that value alone doesn't distinguish them from shell commands. Both `task_type` and `tool_use_id`, the associated tool use ID, are optional and can be `None`.